**Q: I had a scheduled task in the Code tab that ran on my old PC, and it's gone after the import. Everything else looks fine. What should I try?**

Start with where the task's folder lives. On Windows, a Code scheduled task whose folder is on a mapped network drive doesn't move with a Claude Desktop on third-party (3P) import. In that case, ask your administrator to copy your data, or create the task again.

In other cases, copy the task's folder to the new device and trust it, then import the export file again. If the task is still missing after that second import, create it again.